Before Claude summarizes a PDF in the Claude Cookbook guide "Summarization with Claude" (published August 7, 2024), the document is converted to a plain string in three steps: extraction, cleanup and truncation. Extraction uses `pypdf` in Python:

```python
import pypdf

def extract_text_from_pdf(pdf_path):
    with open(pdf_path, "rb") as file:
        reader = pypdf.PdfReader(file)
        text = ""
        for page in reader.pages:
            text += page.extract_text() + "\n"
    return text
```

Cleanup belongs to a function called `clean_text`, and truncation to one called `prepare_for_llm`. A single wrapper, `get_llm_text(path)`, chains all three and returns the text that gets placed in the prompt.